# Five assumptions about Claude's effort setting, checked

Effort is the Messages API setting (`output_config.effort`) that decides how many tokens a Claude model spends. Each belief below fails on at least one model.

**"Leaving effort out gives me `high`."** Claude Opus 5.5 defaults to `medium`, which is also its recommended start. Claude Opus 5 and earlier Opus models default to `high`, so changing only the model name lowers such a request by one level. Claude Sonnet 5.6 likewise defaults to `medium`, a level under earlier Sonnet models that support effort.

**"A level means the same thing after an upgrade."** Claude Sonnet 5.6's levels are calibrated differently from those of Claude Sonnet 5.5, so retest. For Claude Opus 5.5, try several levels on your own tasks instead of copying old settings.

**"Lower effort gives shorter answers."** On Claude Opus 5, effort sets the volume of thinking. It doesn't reliably shrink the visible reply, so ask for a length in the prompt.

**"Low settings are always weak."** Claude Fable 5 at lower settings often beats the `xhigh` performance of prior models. Its default, `high`, fits most tasks and `xhigh` fits the most capability-sensitive ones, while `medium` or `low` suit routine work, tasks that run longer than necessary, or a more interactive pace.

**"`max_tokens` only limits the reply."** It is a hard limit on thinking plus response text. Claude Fable 5.1 starts at `high`, rises to `xhigh` or `max` for its most capability-sensitive agentic and coding work, and needs a large limit at all three. The large-limit advice covers `high` and `xhigh` on Claude Fable 5, and `xhigh` or `max` on Claude Opus 5.5.